Threshold compaction, the beta feature that automatically summarizes older context at a token threshold, supports 17 models through the Messages API on Claude Models on Google Cloud (Google managed) and on Microsoft Foundry (hosted on Anthropic):

- Claude Fable 5.2, Fable 5.1 and Fable 5
- Claude Mythos 5.2, Mythos 5.1 and Mythos 5
- Claude Opus 5.6, Opus 5.5, Opus 5, Opus 4.8, Opus 4.7 and Opus 4.6
- Claude Sonnet 5.6, Sonnet 5.5, Sonnet 5 and Sonnet 4.6
- Claude Haiku 5.5